**Which Claude Code Action features carry a stability warning?**

A team deciding whether a GitHub workflow can rely on a feature in production needs to know whether that feature is supported. For anything labeled experimental in the anthropics/claude-code-action repository, it is not. Such features are regarded as unstable, production use is unsupported, and they can be changed or removed at any time. That warning is the opening note of `docs/experimental.md`, the Experimental Features page of Claude Code Action, the GitHub action that answers questions and implements code changes on PRs and issues.